**`oidc.groups_jsonpath` (Claude apps gateway)**

`oidc.groups_jsonpath` is a setting of the Claude apps gateway, added in Claude Code 2.1.331. It reads groups from the matching entries of a list of objects. The matching is expressed in JSONPath, the query syntax for JSON defined in RFC 9535, and the setting accepts only a small subset of that syntax rather than the full language.

```
oidc.groups_jsonpath
```